How much has an organization spent on Claude in Microsoft Foundry? The answer is displayed as a combined quantity of Claude Consumption Units (CCUs), the billing unit used on the Azure Marketplace, where 100 CCUs represent $1.00 USD of fees after discounts. The tool that provides this cost visibility, showing CCUs in aggregated form, is Azure Cost Management.